**Q: I'm putting together a web app with the Zoom UI Toolkit, and it would save me some work to drop the Video SDK secret into my frontend code and make tokens there. Any reason I shouldn't?**

Don't do that. The UI Toolkit reference in the partner-built Zoom plugin for Claude, found in Anthropic's knowledge-work-plugins repository, warns: "UI Toolkit depends on Video SDK auth; keep `ZOOM_VIDEO_SDK_SECRET` off the client."

The Zoom UI Toolkit relies on Zoom Video SDK authentication, so your app needs the secret, but its listed use is server-side token/signature generation. The arrangement that the plugin describes is to generate `VIDEO_SDK_JWT`, a runtime-only token, on the server and return short-lived tokens to the browser.